**My `claude-security` run stopped because auto mode isn't available. Can I switch it to some other mode?**

The Claude Security plugin's `claude-security` shell command runs in Claude Code's auto mode, and it stops when auto mode isn't available. What you do next depends on the reason.

If the cause is that your Claude Code model doesn't support auto mode, add `--model` and name a model that does:

```bash
claude-security --provider <provider> --model <model>
```

Replace `<provider>` with `anthropic`, `bedrock`, `vertex`, or `foundry`, and `<model>` with a model that supports auto mode. If auto mode is unavailable for any other reason, run the vulnerability scan inside a Claude Code session instead of from the shell.